The purchasing department at a hotel chain prefers to pay vendors after a service has been used. Its engineering manager, Lucía, keeps filing special requests to pay upfront for Claude API usage, and she also expects to need rate limits tailored to a coming launch.

Monthly invoicing fits her company's process. It bills a Claude Console organization monthly in arrears, meaning after the usage has happened, instead of through credits bought upfront. It applies to Console organizations that have an invoicing arrangement set up through Anthropic's Sales team, so Lucía's next step is to contact Sales. The same team is the contact for custom rate limits and for hands-on support, which lets her raise the launch as well. Without such an arrangement, the organization continues on prepaid usage credits, as most organizations do.